The Claude Code VS Code extension bundles a copy of Claude Code, and the extension's version number matches the version of that bundled copy. Reading the extension's version therefore tells you which Claude Code version it includes. This is useful because features and commands have minimum versions, and a missing one is a reason to update the extension in the Extensions view.